**Getting callbacks to fire in a console app using the Zoom Video SDK for Windows**

Console programs have no automatic message pump, so Zoom Video SDK for Windows callbacks stay silent in them until one is written. The same holds for custom main loops and for any application outside the standard WinMain/WndProc structure, whereas a WinMain GUI program with a standard message loop needs no change. The fix drains pending Windows messages on each pass of the main loop, runs the program's own logic, and calls `Sleep(10)`. The draining is done with `PeekMessage`:

```cpp
MSG msg;
while (PeekMessage(&msg, NULL, 0, 0, PM_REMOVE)) {
    TranslateMessage(&msg);
    DispatchMessage(&msg);
}
```